**What Claude Code does with CwdChanged hook output**

`CwdChanged` hooks in Claude Code, which run when a shell command changes the working directory, have no decision control and can't block the change. From their JSON output, Claude Code reads `watchPaths`, the dynamic list of files for the `FileChanged` event, and `systemMessage`. It discards `continue`. In an interactive session, the `systemMessage` text shows as a brief terminal notification, and it doesn't reach the SDK message stream.

```json
{
  "systemMessage": "Switched project directory"
}
```